After unzipping the single-cell RNA-seq quality control skill into a `single-cell-rna-qc` folder inside `~/.claude/skills/`, you still need to confirm that Claude Code lists it. Launch Claude Code and check that the name single-cell-rna-qc appears among the skills shown. The command to enter for this last installation step is:

```
/skills
```